`resolution`, `resolved_by` and `resolved_at` are three nullable fields of `BetaSpendLimitIncreaseRequest`, the object that the Claude API's beta organization API returns when a spend limit increase request is denied. `resolution` says how the request was resolved and stays `null` while the request is pending. `resolved_by` identifies who approved or denied it, or is null. `resolved_at` holds either a date-time string or null.